**Custom tool policy in Python: nested under `default_config`, or somewhere else?**

Somewhere else. In Claude Managed Agents (beta), `default_config` belongs to toolsets. A custom tool is its own entry in the `tools` list, and `permission_policy` is a sibling of `name`, `description` and `input_schema`:

```python
agent = client.beta.agents.create(
    name="Support Agent",
    model="claude-opus-5-6",
    tools=[
        {
            "type": "custom",
            "name": "add_ticket_note",
            "description": "Add an internal note to one support ticket and return the note ID.",
            "input_schema": {
                "type": "object",
                "properties": {
                    "ticket_id": {"type": "string"},
                    "note": {"type": "string"},
                },
                "required": ["ticket_id", "note"],
            },
            "permission_policy": {"type": "auto"},
        },
    ],
)
```

With `auto`, the server decides per call whether to allow, deny or ask. Your application executes the tool, so it has to act on that outcome, and you should be on the latest SDK version before setting the policy.